**Q: If my valuation isn't finished yet, the initiating-coverage skill will just drop in placeholder charts and carry on, right?**

No. The Task 4 (Chart Generation) reference for the initiating-coverage skill, in Anthropic's anthropics/financial-services repository, rules that out. It tells Claude not to start charting unless Task 1 (Company Research), Task 2 (Financial Modeling) and Task 3 (Valuation Analysis) are all complete. The stated reason is that starting without their outputs results in incomplete charts.

When any of the three is missing, the instruction is to stop immediately and inform the user which tasks need to be completed first. In your case that would be Task 3. The reference also says: "Do not attempt to create placeholder charts or skip charts due to missing data."